`workflow_run.created`, an event on a Claude Managed Agents (beta) session stream, supplies the labels of a dynamic workflow run. A dynamic workflow is the plan an agent writes to divide a job into phases. The event holds a name and a description for the run as a whole, and a name and a description for every phase. Names are cut to 64 characters, so a longer name written by the agent arrives shortened. The event does not contain the workflow's text.